A Claude Platform on AWS organization differs from the Anthropic organization you moved away from mainly in two areas, billing and authentication, and AWS handles both. Outside those areas, everyday API usage works as it does on the first-party Claude API. The exception is the platform's documented feature limitations: some features behave differently there and some are not supported, so parity with the first-party API is not complete.